**Which organization does this API key belong to?**

*I've got three Anthropic API keys sitting in different env files and I've completely lost track of which org each one goes with. Any way to check?*

Call the Claude API endpoint `GET /v1/organizations/me` once per key. It describes the organization tied to whichever key authenticates the request, and the response includes that organization's `id` (a UUID) and its `name`. Set `ANTHROPIC_API_KEY` to the key you want to identify, then run:

```bash
curl https://api.anthropic.com/v1/organizations/me \
    -H 'anthropic-version: 2026-10-21' \
    -H "Authorization: Bearer $ANTHROPIC_API_KEY"
```

Repeat with the other two keys and compare the `id` and `name` values that each call returns.